**An entry with `title` and `artifact_type` but no `filename`. What am I looking at?**

*Found it on an assistant message from the Compliance API, and it doesn't match my file schema.*

You are reading the `artifacts` array. An artifact is a versioned document, for example code or Markdown, that the assistant generated or updated in that response. A sample entry from Get chat messages, which serves Claude Enterprise organizations:

```json
{
  "id": "claude_artifact_01HqRsTuVwXyZa2BcDeFgH4J",
  "version_id": "claude_artifact_version_01KmNpQrSt3UvWxYz5AbCdEfG",
  "title": "Dashboard Requirements Draft",
  "artifact_type": "text/markdown"
}
```

The `id` names the artifact and `version_id` names this revision of it. The array can be `null`, and it is not a complete inventory: code artifacts with the `cart_` prefix are never listed there, and a Research report can be missing from it.